**What failure cases should I handle around `forkSession()` in the TypeScript Agent SDK? I was planning to check for `undefined`, as I do with `getSessionInfo()`.**

That check won't catch them. `getSessionInfo()` returns `undefined` for a session it can't find, whereas `forkSession()` throws. It does so in these cases:

- `sessionId` is not a UUID.
- The session can't be found, or it contains no messages.
- `upToMessageId`, the optional `uuid` of the last message to copy, matches nothing in the transcript.

Wrap the call in `try`/`catch`:

```typescript
import { forkSession } from "@anthropic-ai/claude-agent-sdk";

async function safeFork(sessionId: string, upToMessageId: string) {
  try {
    return await forkSession(sessionId, { upToMessageId });
  } catch (err) {
    console.error("Fork failed", err);
  }
}
```

`listSessions()` gives you session UUIDs, and `getSessionMessages()` gives you message `uuid` values.